**Where organization access and plugin methods live in the Python SDK**

Working from Python with an organization's role-based access control (RBAC) groups and roles, its plugins, its plugin marketplaces or its Academy enrollments means sending requests to paths under `/v1/organizations/`. The Anthropic Python SDK wraps those endpoints as beta methods, and listing any of these resources gives back a `SyncPageCursor` of items. All of them are reached through `client.beta.organization`, under the attributes `rbac_groups`, `rbac_roles`, `plugins`, `plugin_marketplaces` and `academy.enrollments`.

```python
# client: an SDK client; params: request parameters
roles = client.beta.organization.rbac_roles.list(**params)
marketplaces = client.beta.organization.plugin_marketplaces.list(**params)
enrollments = client.beta.organization.academy.enrollments.list(**params)
```